A podcast producer runs live recordings as Zoom webinars embedded in her site. Sometimes a listener should come on camera as a guest, and sometimes one only needs the microphone for a quick comment. Her developer is adding controls for both.

The Zoom plugin's Meeting SDK webinars reference, in Anthropic's knowledge-work-plugins repository, covers each case with the Web SDK's webinar client, and these actions are for the host only. `promoteAttendee` makes an attendee a panelist, which allows video and audio, and `demoteAttendee` returns them to attendee. For the quick comment, `allowAttendeeTalk` grants a temporary unmute and `disallowAttendeeTalk` takes it back.

```javascript
// Web SDK (host only)
const webinarClient = client.getWebinarClient();

await webinarClient.promoteAttendee(userId);
await webinarClient.demoteAttendee(userId);

await webinarClient.allowAttendeeTalk(userId);
await webinarClient.disallowAttendeeTalk(userId);
```